# Troubleshooting: Claude Managed Agents failures after a model retirement

Claude Managed Agents (beta) never upgrades an agent to a newer model on its own. Anything still using a model after the retirement date on the Model deprecations page starts to fail, and the symptom tells you what was missed.

**Creating a session returns a 400 error.** First look at the agent version being requested. If the retired model is its main model, or the model of its advisor (a second model the agent consults), that explains the error. Update the agent and send again the model settings you want to keep. Code that pins a version at session creation must pin the new one.

**The 400 error persists although the agent's own models are current.** Inspect the other agents that this agent lists. A listed agent on a retired model makes session creation fail for the agent that lists it. Fix this in two steps: update the listed agent, then update the listing agent so that its list references the new version.

**Turns fail in a session that already exists.** Every new turn produces a `session.error` event whose type is `model_request_failed_error`. The model of an existing session cannot be changed, so start a new session with the updated agent.

**A scheduled deployment has stopped producing sessions.** The first scheduled run after retirement fails, and from then on the deployment stops starting sessions. Move the deployment to the new agent version.